The **Connect storage** dialog in the Claude Console supplies the setup file, a CloudFormation template or Terraform file, for customer-owned Amazon S3 storage with Enterprise Frontier Safeguards (in beta). If the file it gives you has fixed role names, such as `anthropic-efs-ingest`, don't run it. Contact your Anthropic account team instead.